**Q: I maintain an MCP server. Do I need to change my message handling or ship a new version because of SEP-1024?**

No. SEP-1024, the Model Context Protocol (MCP) proposal created on 2025-07-22 on local server installation security, puts its new requirements on MCP client implementations. The core MCP protocol and the wire format are left untouched, and existing MCP servers remain unchanged, which is why the proposal rates that impact as low. Because it deals with how clients behave rather than with what travels over the wire, it raises no backward compatibility issues at the protocol level. The implementation work falls on developers of clients that offer one-click local server configuration.